**I prefer the keyboard. Is it right that the Code Modernization plugin has slash commands for toggling its live pane and for signing the brief?**

Yes. The plugin's early-access live progress pane in Claude Code comes with both:

```
/modernize-panel [open|close|json]
/modernize-sign [name, role]
```

`/modernize-panel` shows or hides the pane. It is the same switch as the pane's **hide** and **show pane** buttons. The `json` argument does something different: it prints the reading that the pane draws from. `/modernize-sign` signs the approval block of the brief, the file from which the pane reads the plan's phases and approval. It takes the approver's name and role as an optional argument.